# Worked example: scaffolding a shopping agent for a shirt store

Suppose a team runs `/scaffold-commerce-agent`, from the commerce-builder plugin in anthropics/commerce-agents, for a store that sells shirts in several sizes.

The platform's global ids contain `/` and `:`. The generated backend treats them as opaque strings and uses them unchanged as product and variant ids, as it would for listing and change ids. If the platform deduplicates a write, its idempotency key comes from the session id plus a hash of the cart lines.

`get_product_details` returns a shirt as a family: `options`, plus `variants` that each have `option_values` and `variant_of`, mapped by the table in `docs/backends.md`. Its docstring records which platform object became which shape and which id a one-variant product carries. An out-of-stock size makes `add_to_cart` raise `Unavailable`, naming in-stock siblings. A family over the size limit is split by its leading option.

Verification starts with the linter, and the type checker if the project has one. The agent is then built on the stub backend with this client from `commerce_common.testing`:

```python
FakeClient([text_message("hello")])
```

One message should yield a `text_delta` event. If the agent is a service, the message travels through the chat route and the reloaded transcript must hold the turn, proving the session store. With credentials, a turn also runs on the real client.

The printed hand-off has the team commit the scaffold with its decision record, check that `requirements.txt` pins the recorded ref or vendors the packages, and wire the remaining TODOs: stubs, session store, checkout handoff. Next come `/add-commerce-flow` with `search-discovery` or `performance-insights`, `/author-commerce-evals` once a flow works, and reading `docs/deployment.md` and `docs/safety.md` before the agent is exposed.